**A login helper script stops finding its values**

Wen maintains a small onboarding script that starts the Claude Code login, captures the printed web address and reads values out of it. After an update the address is much shorter and her script comes up empty. A colleague has a different complaint: opening the short address shows him an error.

One environment variable serves both. Claude Code 2.1.330 (November 20, 2026) made the claude.ai sign-in link shown by `/login`, `claude auth login` and `claude setup-token` much shorter, and added `CLAUDE_CODE_FULL_SIGN_IN_LINK=1` to print the full sign-in link. It is meant for the cases where the short link shows an error or a script reads values from the link.

```
CLAUDE_CODE_FULL_SIGN_IN_LINK=1 claude auth login
```

With the variable set to `1`, Claude Code prints the full link.